**Can I get my formatter to run every time Claude Code edits a file?**

Yes, use hooks. In Claude Code, Anthropic's agentic coding tool, a hook runs a shell command before or after an action that Claude Code takes. Auto-formatting after every file edit is a typical example: your formatter is the shell command, and it runs once the edit has been made.

Hooks work on the "before" side too. You can, for instance, have lint run ahead of a commit, so the check happens before Claude Code commits the changes.